Before writing any application code, Fatima wanted to try the call once from a terminal and see what her Claude Enterprise organization returns for a particular plugin release.

A single curl command against the Get Plugin Version endpoint of the Claude API's Plugins API is enough:

```bash
curl https://api.anthropic.com/v1/organizations/plugins/$PLUGIN_ID/versions/$VERSION \
    -H 'anthropic-version: 2026-10-21' \
    -H "Authorization: Bearer $ANTHROPIC_API_KEY"
```

She sets `PLUGIN_ID` to the Plugin's `plugin_` ID and `VERSION` to a `pluginver_` ID or `latest`. The key travels as a bearer token in the `Authorization` header. It must be an Admin API key with `read:plugins` or `read:org_audit`, or, while the Compliance API is enabled, a Compliance Access Key with `read:compliance_org_data`. The `anthropic-version` header is required here because the command sends no beta header.